**One session or several in Claude Code**

The number of sessions involved decides how to split up work in Claude Code. When the work has to go across several sessions, turn to running agents in parallel. When it stays inside one session and you only want a side task handled in a separate context, with a summary coming back, the feature that fits is the subagent, because subagents are limited to a single session.